Long-term memory drift is a subtle threat to AI agents described in Anthropic's guide "Zero Trust for AI Agents." Summaries or peer-agent feedback gradually shift the agent's stored knowledge or goal weighting, producing behavioral deviations over time. These deviations are difficult to detect because no single change appears malicious.